**Our support team wants to ask Claude in Slack how parts of our codebase work. If I give Claude Tag read-only access to the GitHub repo, it won't be able to open a pull request, right?**

That is right, with one condition. When a repository is set to Read-only for Claude Tag, people in a Slack channel, such as a support or sales channel, can ask Claude how the code works. Claude can't push changes or open pull requests under that access. The exception is another grant: if some other grant allows pushing or opening pull requests, the read-only setting is not what decides it. Anthropic described this behavior in its changelog entry of December 7, 2026.